**Which account an HTTP-started Claude Code task belongs to**

Wen is a backend developer whose company already builds on the Claude Platform API. A colleague showed her a saved coding job that starts from an HTTP call to `api.anthropic.com`, and she assumed it was one more part of the API she already uses.

It isn't. The job is a Claude Code cloud scheduled task (formerly a routine, in research preview), and its `/fire` endpoint is available to claude.ai users only. It is not part of the Claude Platform API surface, even though its reference, "Trigger a routine through the API", is published in the Claude Platform documentation.

To use it, Wen needs scheduled tasks on a Pro, Max, Ultra, Team, or Enterprise plan. She adds an API trigger to a task at claude.ai/code/routines, generates that task's own token, and sends it as `Authorization: Bearer` with each POST.